Piers MacDonald, CTO at the EDI platform Orderful, is quoted in the Claude Tag guide for startups (November 13, 2026) on his team's use of Claude Tag, which lets people assign Claude tasks in Slack. "Something that took weeks or months before just took a Slack conversation," he said. He also described a change for light features whose value is hard to prove: they used to stall in the backlog and now have a route out of it.